In the Fable and Mythos families, strict tool use is supported on seven models. The feature makes tool inputs follow the tool's JSON Schema when a Claude API tool definition sets `strict: true` and the stop reason is `tool_use`. The three Fable models are `claude-fable-5-2`, `claude-fable-5-1` and `claude-fable-5`. The four Mythos models are `claude-mythos-5-2`, `claude-mythos-5-1`, `claude-mythos-5` and `claude-mythos-preview`.